**Q: I dumped a very long file into my Claude Code mod's UI and the tail end is missing. A second experiment got refused with a "nested more than 100" message. Are those the same limit?**

They are two different limits on the tree your `ui.render` hook returns. The first is on text: only the first 100,000 characters of text in one tree are drawn, which explains the missing tail.

The second measures the tree's depth and size counted together with its prop values. On Claude Code v2.1.326 or later, Claude Code refuses anything `nested more than 100 lists and objects deep` or with `more than 1000000 values once written out`. Deeply nested or very large data passed in a prop counts here, so look at your props as well as your elements.